When an administrator needs to control which plugin marketplaces developers can add to Claude Code and install from, the tool is an allowlist of marketplace sources. That allowlist lives in the key `strictKnownMarketplaces`. Only an organization's deployed settings, known as managed settings, can carry it, so a team cannot set it by committing it to a project's `.claude/settings.json`, and an individual cannot set it in a personal settings file.